**Quickest check for a rejected Claude ID token?**

*Sign in with Claude, token rejected by our login library. One thing to look at first, please.*

Read `alg` in the ID token's header. That field names the algorithm that signed the token. Then find out which algorithm your library or service expects and compare the two values. A difference means an algorithm mismatch, which can cause the rejection. A typical example is a library that expects RS256 receiving an ES256 token, because Anthropic signs with ES256 until the app is switched to RS256 in the Claude Console. The first fix to consider is setting the library to ES256, if it can verify that algorithm. Sign in with Claude is in beta, so behavior can change.